**Q: We've got a chat UI and a background agent loop sharing one Claude API key. I figured I'd measure preserved-thinking breaks once for the whole key. Fine?**

Measure them separately. A shared key does not make them one harness: an interactive chat path and a background agent loop are distinct traffic classes, each with its own way of assembling requests. Preserved thinking, on models that have it such as Claude Fable 5.2, invalidates `thinking` blocks when earlier `system`, `tools` or `messages` content changes, and which edits happen depends on the code path. List your traffic classes at the start of the migration. Then build the break profile (which conversations break, and where), apply the fixes, and run every validation per class.